**Q: Does the wording of a code-review question affect whether Claude Fable 5.1 refuses it? Our CI bot's template asks if each submitted program compiles.**

Yes, and your template uses one of the phrasings to avoid. Claude Fable 5.1 runs safety classifiers, and compile-check wording makes them more likely to block a harmless request by mistake. A blocked request comes back with `stop_reason: "refusal"`.

Replace this:

```text
Does this program compile without errors?
```

with this:

```text
Are there any bugs in this program?
```

The rewrite reduces the likelihood of a false positive but doesn't rule one out, so the bot should still handle refusals. Lesser-known programming languages and base64-encoded tool output also make false positives more likely on Claude Fable 5.1.